# Decision Guide: Opus 5.5 or Sonnet 5.5 for Coding and Agents

Two models on Anthropic's Claude Platform are described with reference to coding: Claude Opus 5.5 and Claude Sonnet 5.5. Three questions help separate them. Prices are per MTok (million tokens).

**1. How long is the coding task?**
For long-horizon coding and large migrations, Anthropic lists Opus 5.5, which it calls the "Daily driver for agentic coding and enterprise work." For everyday coding and developer loops, it lists Sonnet 5.5, described as a "High-performance model for coding and agents."

**2. What does the agent do?**
Multi-step agents that work across enterprise tools and data fall under Opus 5.5 in Anthropic's lineup. Customer-facing agents and multi-tool workflows at scale fall under Sonnet 5.5.

**3. What matters more, cost or speed?**
Sonnet 5.5 costs $2 / MTok for input and $10 / MTok for output. Opus 5.5 costs $4 / MTok for input and $20 / MTok for output, exactly double. The same ratio holds for prompt caching at the 5-minute TTL: Sonnet 5.5 charges $0.10 / MTok for a cache read and $2.50 / MTok for a cache write, against $0.20 / MTok and $5 / MTok for Opus 5.5.

A team that wants Opus 5.5 with quicker responses has one more option. Fast mode for Opus 5.5 delivers up to 2.5x faster speeds, according to Anthropic, and is charged at 2x standard pricing. The speed figure is an upper bound, while the price multiplier is stated as a flat 2x.